An escape-room company's hint engine on Claude Fable 5.2 silently replays its last request while players puzzle over a lock, so the room's long script stays inexpensive to reuse. The developer is writing a guard that decides which requests may be replayed.

This replay is a prompt cache keep-alive sent with `max_tokens: 0`, and that setting follows the same rejected combinations as cache pre-warming. On Claude Fable 5.2, Claude Fable 5.1 and the Mythos counterparts, the guard has three cases to cover:

- `stream: true`, fixed by turning streaming off for the keep-alive.
- Structured outputs (`output_config.format`), which call for the 1-hour TTL instead.
- Message Batches, which also call for the 1-hour TTL.

Forced `tool_choice` and `thinking.type: "enabled"` need no check. Both already return 400 on these models, so no earlier successful request can contain them.